Once a handler has `data.id` from a user profile event, its next step is fetching that profile to learn what changed. (Anthropic isn't sending these events, part of the Claude API's organization webhooks beta.) Go calls the method `client.UserProfiles.Get()`, while C# has `client.UserProfiles.Retrieve()`. Java uses `client.userProfiles().retrieve()`, Rust `client.user_profiles().retrieve()`, TypeScript `client.userProfiles.retrieve()`, PHP `$client->userProfiles->retrieve()`, and Python and Ruby `client.user_profiles.retrieve()`. From a terminal, run `ant user-profiles retrieve`. The HTTP request behind each is `GET /v1/user_profiles/{id}`.